**Questions and Answers: Zain Lakhani of Pendo on Small Teams**

Zain Lakhani is Chief AI Officer at Pendo, which makes product analytics and AI tools. The answers below summarize what he said in Anthropic's customer Q&A with the company.

*What persuaded Pendo to take building with Claude seriously?*
It was the early work on Novus, Pendo's product that detects and fixes usability issues in customer applications. Lakhani and the CEO shipped production software with the Agent SDK, and he said that is what convinced Pendo "this was real."

*What general lesson did he draw?*
He argued that the barrier to entry is much lower than people think. His evidence was that two people could build and launch a product even though one of them was also running a company.

*Does he think useful software requires a full dev team?*
No. Lakhani said a full dev team isn't needed to build something useful, and that this makes Pendo's people feel powerful. He described the progress of the company's strongest Claude Code adopters as "stunning" in pace and offered the line, "Build like an engineer. Think like a team of ten."

*How good is what employees produce, and does it last?*
According to Lakhani, Pendo found that for presentations and internal tools, Claude Code gives higher fidelity outputs than alternatives. Employees build web pages and dashboards that are deployed and shared inside the company, and he said these stick around rather than serving as one-off analyses.